# Interface notes: what callers may assume after Delete file

These notes set the contract for an internal wrapper around the Delete file endpoint of the Compliance API (Claude Enterprise only, `delete:compliance_user_data` scope). The endpoint handles chat files and project files, and each successful call is permanent.

**Callers may assume**

- The file is deleted even if a different chat or project uses it.
- A file that is already deleted returns 404.
- For an attachment of a project in the new projects experience, the API no longer returns the file and the stored content is then erased, though some content can be left behind.

**Callers must supply**

- The *current* ID for a new-experience attachment, plus an export beforehand if the file has to be kept.
- For files that Claude gave a user, the `claude_file_` IDs found in `generated_files` and in `files` on assistant messages. Get chat messages returns them only until the chat is deleted and might not cover every remaining file. The Delete file calls may come before or after the chat delete.

**Callers must not assume**

- That a copy in a chat's session in the cloud is gone. Deleting the chat removes sessions started for it, but not the sessions those started.
- That the copy kept for running code is gone, when the file was uploaded to a chat with code execution on. Every chat using the file must be deleted to remove it.

**Neighboring endpoints.** Delete project, for a new-experience project, removes the project with its remote sessions, attachments, and Claude's memory for it, stopping a running session. It can delete the cloud session behind a chat of an upgraded classic project. That chat stays readable through Get chat messages, may refuse new messages, and may lose session-only content. Delete chat deletes it.